**AI Video Enhancer Studio: a video plugin in the Claude marketplace**

AI Video Enhancer Studio is a plugin listed in the Claude marketplace on claude.com. It shares its name with the software it controls. The plugin lets an AI agent use AI Video Enhancer Studio on the user's Windows PC, so that video enhancement work can be requested from the agent.

Four operations on video are named in the listing:

- **Upscaling** raises a video's resolution.
- **Stabilizing** reduces shake in the footage.
- **Denoising** removes visual noise, such as grain or speckle, from the picture.
- **Frame-rate conversion** changes the number of frames shown per second.

These operations are carried out on an NVIDIA RTX GPU. A GPU, or graphics processing unit, is the graphics processor in a computer, and RTX is a line of GPUs made by NVIDIA. The environment that the listing describes therefore has two parts: a PC running Windows and an NVIDIA RTX GPU to do the processing.

As for where the work happens, the marketplace listing gives a short statement: "Runs locally on your files." Running locally means that the software operates on the user's own machine, and the files in question are the user's own videos. By the listing's account, the AI agent is where requests come from, while the Windows PC and its RTX GPU are where the videos are processed.